A legal operations analyst has a list of small housekeeping requests: shorter explanations on redlines, a new signature block, a different folder for incoming contracts, and a check on the e-signature connection. He wants to know where each one lives.

The practice profile of the commercial-legal plugin in Anthropic's claude-for-legal repository, which is the team's stored configuration, sorts them into four groups:

- **Review preferences:** redline style, explanation depth, and whether to produce a stakeholder summary by default.
- **House style:** document format, signature block, renewal-alert channel and deviation-log format.
- **Workflow:** matter workspace paths, intake path and renewal watcher cadence.
- **Integrations:** the status of Ironclad, DocuSign, Slack and document storage, plus fallbacks.

His requests fall into those groups in order. He runs `/commercial-legal:customize` and works through them one change at a time, as the skill directs.